`claude self-hosted-agent-proxy doctor` checks Claude Code's self-hosted Agent Proxy. Run it as the proxy's account, by the full path of that account's `claude`, because from your own login it reports failures that are expected there. On a VM whose unit (the proxy's systemd service file) sets `SELF_HOSTED_AGENT_PROXY_KEY_FILE`, pass the same path with `--key-file <path>`. For example:

```bash
sudo -u agent-proxy -H /var/lib/agent-proxy/.local/bin/claude self-hosted-agent-proxy doctor --key-file /etc/agent-proxy/agent-proxy-key
```